**Separate keys for staging and production**

*We gave staging its own Analytics API key so that test runs against the Claude Enterprise Analytics API can't slow the production sync. That isolates the quotas, right?*

It doesn't, if both keys belong to one organization. The rate limit is applied to the organization, not to each key. The default is 60 requests per minute, and that single allowance covers all endpoints in this API. A staging run that sends 40 requests in a minute leaves 20 for production, whichever keys and endpoints they use. Schedule test runs away from the sync or throttle both against one shared budget. If 60 per minute is too little for your use case, contact your Anthropic account team to discuss adjusting the limit.